`/claude-api` enlists Claude's help in building with Claude Sonnet 5.6. To move an existing project to the model:

```text
/claude-api migrate this project to claude-sonnet-5-6
```

To start something new on it:

```text
/claude-api build a small app that uses claude-sonnet-5-6
```

The command also handles two related requests: reporting what a move to `claude-sonnet-5-6` would break while leaving the code untouched, and updating a project's prompts for the model.